S&P Global's IB/M&A tear sheet has a smaller core when the subject is a private company: the header, business overview, financials and relationships, while other parts may be sparse. The tear-sheet skill in anthropics/financial-services also asks Claude for "two-page discipline." Claude is told to estimate the page count mentally before rendering. If Business Relationships and M&A Activity together will exceed one full page, it is to begin trimming by the cut order, the skill's ranked list of what to remove first.